Leaving one parameter unset makes a request run a level higher once `claude-opus-5-5` is swapped for `claude-fable-5-2`, going from `medium` to `high`. The API reports no error, and the only signs are changes in spending, response time and output. To control this, state the level in each request and compare the levels again on your own evals. The parameter, which governs thinking depth, is `effort`.